When a user says "use Sora", "Sora 2" or "Sora kalitesi", with audio fidelity as the explicit driver, the QuickDesign skill allows Claude to generate the video with Sora 2 Image-to-Video, slug `sora2-i2v`. The only other trigger the skill accepts is a brief for a cinematic single shot rather than a multi-segment UGC (user-generated content) piece. Outside those two cases, the skill, which is published in anthropics/claude-plugins-community, directs Claude not to use Sora 2.